Light yellow in the review grid means a cell is `unclear` or `needs_review`, light gray means `not_present`, and the default fill means `answered`. Every group is followed by a `Verified` column that starts empty and offers the choices `✓ | ✗ | ?`. On the Google Sheets API side, `setDataValidation` creates that dropdown, and a `repeatCell` request in `batchUpdate` sets `userEnteredFormat.backgroundColor`. This scheme belongs to the Google Sheets output spec of the tabular-review skill in Anthropic's claude-for-legal repository.